Priya is a backend developer with a Claude Code CLI session open on her laptop all afternoon. She keeps coming back to the terminal to type the same request to Claude again, and she would like the repetition to happen on its own while she works in that session.

The feature for this is `/loop`, part of in-session scheduling in Claude Code. It schedules local tasks within an open CLI session, and those tasks run on Priya's own machine. Her session is already open and her laptop is on, so `/loop` matches the job.

Cloud scheduled tasks, formerly called routines, are a separate Claude Code feature, currently in research preview. They run in the cloud and keep working with the laptop closed. Priya would choose one for work that must continue overnight, and `/loop` for repetition inside the session in front of her.